**A genealogy service that kept turning the dial up**

Each time a family tree came back with a doubtful link, the developer of a genealogy service doubled the reasoning allowance for Claude Opus 4.5. It now stands at 48,000 tokens. The trees barely improve, replies take longer, and some requests time out.

This is the expected trade-off of extended thinking, the Messages API setting with type `"enabled"` and `budget_tokens`. A larger budget permits more reasoning, but the returns diminish and latency grows. Reading `usage.output_tokens_details.thinking_tokens` shows how much Claude used, which helps decide whether to lower the number.

If the hardest trees do need a budget above 32,000 tokens, send them through batch processing to avoid timeouts. The budget must remain under `max_tokens`. Extended thinking is deprecated, and the request would get a 400 error on Claude 4.7 and later models.